# Worked example: a quarterly review of shared Claude Cowork plugins

Tomás is the named owner of two Claude Cowork plugins, each a bundle of skills, that his company distributes through its private marketplace, the admin-managed catalog of company-approved plugins. As owner, he reviews changes, runs the evals after edits, and decides when a plugin is updated or retired. He follows a quarterly review rhythm, a reasonable starting point for keeping shared plugins from going stale.

Each review asks three questions: what is installed, what is actually getting used, and what has gone stale?

**First plugin: event planning.** It was published as Available to install, so it sits in the company Directory and people install it only if they want it. Tomás finds that a few colleagues installed it and that nobody runs it any more. The practice for a plugin nobody runs is to retire it, and as owner he makes that decision.

**Second plugin: renewal preparation.** Colleagues use this one regularly, and two of them have suggested an improvement to one skill. Neither could make the change directly, because teammates can use a company-distributed plugin, and turn it off unless it is Required, but can't edit it. Updates flow from the maintainer. Tomás amends the skill and runs the evals on the edited version. The cases he cares about hold up, so the update can go out to everyone.

He ends the review with one retirement and one amendment, and schedules the next review for the following quarter.